A newsroom's deploy bot announces "fact-check plugin is live" whenever an upload succeeds, and editors sometimes reply that nothing changed. A successful upload to the Claude Enterprise Plugins API shows that a version was stored. It does not show that members are served it, since a pinned plugin holds new versions until someone chooses one.

The check is to read the plugin and compare its `served_version_id` with the `id` in the create-version response. In the Anthropic Python SDK:

```python
client = anthropic.Anthropic()
plugin_id = "plugin_01Hq3vX8kZcN2mB7pR4tY9wL"

with open("dist/fact-check.zip", "rb") as archive:
    version = client.organization.plugins.versions.create(
        plugin_id, files=[archive], release_notes="Updates the checklist."
    )

plugin = client.organization.plugins.retrieve(plugin_id)
print(plugin.served_version_id == version.id)
```

The bot should announce only when the two IDs match. Uploading requires the `write:plugins` scope, and reading the plugin requires `read:plugins`.